Four prefixes beginning with `review-` get different treatment from a single IAM role in customer-owned storage on Amazon S3 (Enterprise Frontier Safeguards, beta):

- `review-cases/`: Safety Cases are written, read and listed.
- `review-summaries/`: summaries are written.
- `review-notices/`: Safety Notices are written.
- `review-responses/`: your team's responses are read and listed only, never written, changed or deleted.

Cases, summaries and Safety Notices can also be permanently deleted. Anthropic does all of this through the `review` role.